**Create Plugin Version (Claude API)**

Create Plugin Version is the Claude API endpoint that adds a version to an organization-owned Plugin. The caller uploads the new version's files.

```
POST /v1/organizations/plugins/{plugin_id}/versions
```

The uploaded version becomes the one served to members, with one exception: if the Plugin's served version has been pinned, the new version does not take over. Pinning is what happens when Update Plugin is used to choose the served version.